Stating a seat, cabin, airline or hotel brand a single time is enough for one Claude marketplace plugin to keep it for future searches, its listing says under the heading "Remembers how you travel". Two entries among its tools carry preference names, `write_preference` in the singular and `read_preferences` in the plural. The business travel plugin with this feature is Otto Travel.